A museum's developer prints only the HTTP status when his script activates an Amazon S3 bucket for a collections-cataloging assistant. He gets 400, changes one setting at random, and reruns it.

The response body already holds his to-do list. In the Claude Admin API, the activate request for External Storage (customer-owned storage under Enterprise Frontier Safeguards, in beta) runs checks on the bucket. When one fails for an Amazon S3 bucket, the 400 error sets `error.details.error_code` to `storage_verification_failed`. The field `error.details.failed_checks` then lists every problem, each as an object with three parts: `check`, `role`, and `message`.

His script should print that whole list. He fixes each problem it names and calls activate again. One entry is handled differently: a `check` of `already_registered` has a fix of its own, tied to earlier use of the setup or bucket name.